**Decision guide: controls and line types for a code map playground**

The code map template in the playground skill (Playground plugin, Anthropic's claude-plugins-official repository) describes interactive diagrams of codebase architecture. Two kinds of choice recur when building one: which control serves a user decision, and which connection type fits a relationship.

*Choosing a control*

- When the user needs to switch between whole views of the system, offer preset buttons, for example Full System or Agent System.
- To show or hide layers such as Client, Server or Data, use checkboxes. Layers occupy horizontal Y-position bands with consistent spacing (for instance y 30-80 for Client and y 130-180 for Server), and node visibility is toggled by layer.
- For connection types, use checkboxes with color indicators; connection visibility is toggled by type.
- Feedback on a single component calls for a click-to-comment modal with a textarea.
- Zoom is handled by +/−/reset buttons.

*Choosing a connection type*

- A request/response exchange or other data passing is `data-flow`, drawn as a solid blue #3b82f6 line.
- A function call or API invocation is `tool-call`, green #10b981 and dashed (6,3).
- An async event or pub/sub link is `event`, red #ef4444 with a short dash (4,4).
- The activation of a plugin or skill is `skill-invoke`, orange #f97316 with a long dash (8,4).
- An import or require relationship is `dependency`, a dotted gray #6b7280 line.

Suppose one module imports another and also publishes async events to it. Those are two relationships, a gray dotted `dependency` and a red short-dash `event`, and the type checkboxes let the user view either one alone.